Two keys are enough for the smallest settings file that the plugin-dev toolkit's plugin-settings skill demonstrates for a Claude Code plugin. One is set as `enabled: true` and the other as `mode: standard`, both inside the YAML frontmatter:

```markdown
---
enabled: true
mode: standard
---
```

Below them sit the heading "My Plugin Configuration" and the single sentence "Plugin is active in standard mode." Saved as `.claude/my-plugin.local.md`, this file is the skill's Basic Configuration template.